The HTTP listener of a webhook channel for Claude Code runs in the same process as the channel's MCP server. It needs access to the `mcp` instance, the TypeScript MCP SDK `Server` object, in order to call `mcp.notification()` and forward each accepted POST body to Claude. A larger project can still split the code into separate modules. Channels are in research preview, and Team and Enterprise organizations must explicitly enable them.